A reliability engineer wants to line up repair tickets against machine stoppages recorded in another system. The draft report from IT shows times with no zone attached, and unfinished tickets carry a zero in the closing column. She asks whether that will do.

It will not, under the maintenance export specification in Anthropic's Claude for Manufacturing plugin. Both `opened_at` and `closed_at` must be ISO 8601 timestamps that include an offset:

```
2026-09-08T06:12:00-04:00
```

The stated reason is that naive timestamps, meaning those without an offset, break cross-system correlation, which is the matching she wants to do.

The zeros need fixing too. `opened_at` is always required. `closed_at` is required once the work order is closed, and while the work order is still open the field stays blank, never zero.